# Decision guide: where to start with a CMEK problem

Customer-managed encryption keys (CMEK) let a workspace's data be protected by a key in your own key management service. The first diagnostic step depends on what you saw and on which product you use.

**The Claude Console shows Connection failed.** The key check failed. That check is identical whether you click **Verify** in the Claude Console, click **Add** on claude.ai, or use the Admin API's validate call. Go to the verification causes for the service holding the key: AWS KMS, Google Cloud KMS or Azure Key Vault.

**You're on Claude Platform on AWS and can't find Verify.** That platform doesn't have the step. Key problems appear when you attach the key to a workspace. Print the policy with the `aws kms get-key-policy` command and compare it with the policy on the setup page. If attaching continues to fail, CloudTrail in the key's account holds a denied `kms:` event that names the calling principal. For cryptographic calls it also shows the encryption context. Correct the cause, then click **Save** again.

**A request returned 503 with `cmek_key_unreachable`.** Anthropic couldn't reach the workspace's key, so send the request again. For an error that persists, confirm the key is available in your key management service, or contact Anthropic support.

**A feature stopped working.** It might be among the features that CMEK turns off. Two lists exist, one for Claude Platform and one for Claude Enterprise.

**None of these match.** Contact your Anthropic account team.